A data team at a biotech startup built a dashboard that shows transcripts of cloud-run Claude sessions as soon as they appear. Occasionally a brand-new session shows "deleted", because the request for its messages came back as a 404, yet the transcript loads a little later.

In Claude's Compliance API, remote sessions are the ones that run in the cloud. A remote session in the `pending` state is still being provisioned and has no transcript yet, so its messages endpoint returns 404 until the session starts. This is an exception to the usual reading of a 404 as content that is gone.

The dashboard should treat a 404 from a `pending` session's messages endpoint as "not started", keep the session ID, and request the messages again once the session has started.